**What benefits does the Euromonitor Passport listing claim for its Claude connector?**

The Euromonitor Passport listing in the Claude marketplace makes claims about time and about workflow. On time, it says the connector, which brings Euromonitor International's market intelligence into Claude, lets users "Cut the time spent finding and validating data, and move from question to decision faster." On workflow, it says that "research, analysis, and drafting all happen in one place," under the heading phrase "Stay in your workflow". These are the listing's own claims about the product. A further benefit it names is that every response includes traceable citations to Passport sources.